**Q: I've sat through plenty of abstract AI talks. What does Anthropic's "Claude for Nonprofits: Moving Your Workflow Beyond Chat" session actually demonstrate?**

Grant writing is the main demonstration. The session takes a single input and runs it four ways: through Chat, a Project, a Skill and a Connector. At each step it pauses to name what changed, with the stated aim of making the difference visible rather than theoretical. A second workflow, donor data analysis, then goes through the same pattern more quickly. Anthropic includes that second run to show that the pattern transfers from one kind of nonprofit work to another.